**Q: I read that the Claude Code desktop app is strictly claude.ai-only. Our team uses a cloud provider and a gateway. Are we stuck with the terminal?**

You have options, because Claude Code Desktop is a partial exception. It normally requires signing in with a claude.ai account, but gateway routing can be configured either in the app or by an administrator.

There is also Claude Desktop on 3P, which runs the Code tab on any of these:

- Its supported cloud providers
- A self-hosted LLM gateway
- The Claude API, with an Anthropic Console API key

Confirm that your provider is among those Claude Desktop on 3P supports. The VS Code and JetBrains extensions are another alternative to the terminal, and they work on every provider.